**Terminal folder access doesn't cover background sessions on macOS**

On macOS, letting your terminal read protected folders is a different grant from letting Claude Code's background sessions read them. The process that hosts those sessions, which you run through agent view (research preview), asks macOS for access on its own behalf. There are two ways to give it that access in System Settings: turn on Full Disk Access for its entry, or allow it under Privacy & Security > Files and Folders. The sign that access is missing for `~/Downloads`, `~/Documents`, `~/Desktop`, or a similar location is the error `Operation not permitted`.